A podcast service written in Rust sends transcripts to Claude for summaries. During busy hours some calls fail because too many were sent, and the developer detects this by searching the error text for certain words.

The Anthropic Rust SDK (in beta) offers typed errors for this. A failed call returns a `CallError`, and errors that come from the Claude API match the `CallError::Api` variant. Comparing `error.kind()` with `ApiErrorKind::RateLimit` in a match guard singles out a rate limit:

```rust
match client.messages().create(params).await {
    Ok(message) => println!("{}", message.text()),
    Err(CallError::Api(error)) if error.kind() == ApiErrorKind::RateLimit => {
        eprintln!("Rate limited: {error}");
    }
    Err(error) => return Err(error.into()),
}
```

The service can put its own handling in the middle arm, such as requeueing the episode. Every other failure reaches the last arm and is returned to the caller.